**`Abuse report: ` issues**

`Abuse report: ` is the prefix that begins the title of a GitHub issue reporting a spam or malicious server in the Model Context Protocol (MCP) Registry, which is currently in preview. The issue is raised on the registry repo, `modelcontextprotocol/registry`. It is the second of two steps, and both are needed. The first is reporting the server as abuse to its underlying package registry, such as NPM, PyPI or DockerHub.